"Active (verified organizations only)" is the status attached to `claude-mythos-5-2`, `claude-mythos-5-1` and `claude-mythos-5` on the Claude API. It means these three Claude Mythos models are in service but closed to any organization that lacks verification. Subtracting them from the 18 current models leaves 15 with the plain Active status. That group is made up of three Claude Fable models, six Claude Opus models, four Claude Sonnet models and two Claude Haiku models.